To see how an AI application behaves in Confident AI, a developer can have the application instrumented with DeepEval's native tracing. The DeepEval plugin for Claude includes a skill for this, intended to trigger when a user wants DeepEval tracing or `@observe` added to something like an LLM app, agent or RAG pipeline. That skill is `deepeval-tracing`. Exporting raw OpenTelemetry traces is covered by a different skill in the same plugin, `deepeval-otel`.